Auto mode is the Claude Code permission mode in which a `/ship` or `/steward` watch (Claude's ongoing work on your pull request) can proceed without asking you. In that mode, Claude can:

* Work on review findings that it judges to be problems
* Post one comment summing up its review
* Push commits to your branch
* Merge the base branch into yours, for example to resolve conflicts
* Work on failing checks and, on most hosts, re-run failed ones
* Answer review comments and resolve threads
* Re-request reviews, on GitHub